**Q: I've got a tunnel ID. What do I call in anthropic-sdk-go to add a certificate to that tunnel, and then check which certificates it has?**

Certificates have their own beta sub-service in the Anthropic Go SDK, `client.Beta.Tunnels.Certificates`. To create one, call `New`, which sends POST /v1/tunnels/{tunnel_id}/certificates and returns `*anthropic.BetaTunnelCertificate`. To see a tunnel's certificates, call `List`, which sends a GET to the same path and returns `*pagination.PageCursor[anthropic.BetaTunnelCertificate]`.

```go
var newParams anthropic.BetaTunnelCertificateNewParams
cert, err := client.Beta.Tunnels.Certificates.New(ctx, tunnelID, newParams)

var listParams anthropic.BetaTunnelCertificateListParams
page, err := client.Beta.Tunnels.Certificates.List(ctx, tunnelID, listParams)
```

Your tunnel ID is the string argument after the context in both methods, followed by the matching params value. Each method also returns an error.